A chess-coaching service has two jobs for Claude: live move-by-move lessons, and an overnight bulk review of finished games. The developer wants smaller requests in both by sending only new messages, and hopes that choosing an older model such as `claude-opus-4-5-20251101` gives a non-beta version of that ability.

Message threads provide it, and the Messages API is the API that supports them. The support status is beta on every model, so `claude-opus-4-5-20251101` and `claude-sonnet-5-5` alike need the beta header `message-threads-2026-08-12`.

For live lessons, the developer adds `"thread": {"type": "create"}` to the first `/v1/messages` request and continues from each new response `id`. The overnight review cannot use threads through Message Batches, where a request item that includes `thread` ends with an `invalid_request_error` in the batch results. A token counting request that includes `thread` also fails, with a 400 error.